A few thousand tokens can be all that is reported when the Claude beta Messages API closes a ~200k-token context through compaction. The figure is small because it measures the server-side request that summarizes the closing context, and it says nothing directly about how big the compacted-away context was. Counts far below the closed context's size are therefore possible. The record that carries this operation-only usage is the `compaction` entry within `usage.iterations`, the per-iteration breakdown of the `BetaUsage` object.